**Splitting a Claude Code mod across files: can imported functions take `$`?**

*I moved a helper to another file as an arrow function and now validation says `a name bound to a function expression, outside the hook's own file`. I thought any import would do.*

An imported arrow function can't receive `$`, the mods API, and that message is how `claude plugin validate` reports it. For a hook to pass `$` to a function from another file of your mod, that file has to declare it with the `function` keyword:

```javascript
export function loadNotes($) {
  return $.store.get('notes')
}
```

Import it by relative path with an `import` declaration at the top of the hook's file. Passing `$` to an imported function also needs Claude Code v2.1.299 or later, which `claude --version` confirms.